**Fetching organization information from Rust**

Organization information reaches Rust code as an `OrganizationInfo` value. The endpoint behind it, `GET /v1/organizations/me`, has a fixed path ending in `me`, with no ID placeholder to fill in. A params struct is still passed, namely `OrganizationRetrieveParams`. In the Anthropic Rust SDK (`anthropic-sdk-rust`) the call is `retrieve` on `client.organization()`.

```rust
// org_params: OrganizationRetrieveParams
client.organization().retrieve(org_params).await
```